Whether you plan to reuse your deployment files shapes the cleanup that precedes credential deletion for a compromised MCP tunnel in Claude Enterprise. Reuse is ruled out for the Helm values and Docker Compose directory if the banner said "This is a beta tunnel." Abandoning a Docker Compose directory means removing its daily renewal. Abandoning an Argo CD Application means deleting it, or automated sync brings the Deployment back. With `kubectl apply`, clear the cluster of the resources in the install's manifests. Together these actions handle what can still run.